**Q: I figured the `/one-pager` slide comes out widescreen. Is that correct?**

It isn't. The strip profile, the one-page company summary produced by the `/one-pager` command in Anthropic's Investment Banking plugin, uses a 4:3 aspect ratio, with dimensions of 10" x 7.5". The command, which lives in the anthropics/financial-services repository on GitHub, specifies two other design points for the slide. Claude applies the profiled company's brand colors, and it includes accent bars on the section headers. Both the brand colors and the accent bars appear again in the quality checklist that the command has Claude go through before delivery.